An orphan lemma, as defined in the presentation guide of Anthropic's math-olympiad skill, is a lemma that is "Stated, proved, cited once, three lines long." It is one of seven anti-patterns that the guide, `presentation_prompts.md`, gives to the presentation agent, the fresh agent that looks for the cleanest write-up of a proof after verification. The prescribed fix is to inline the lemma rather than keep it as a standalone statement.